**Q: I'm building a dashboard for Claude Managed Agents sessions and want a badge per workflow run: "paused" or "running" after a user interrupts. Which events give me that reliably?**

None that you can count on. When a Claude Managed Agents (beta) session receives `user.interrupt`, the agent's turn stops, but its dynamic workflow runs might pause or might keep running, and the runs' events might not show which happened. A badge derived from the stream could be wrong in either direction.

Show something honest like "interrupted, state unknown", and offer the two actions that settle it: a `user.message` asking the agent to continue its runs, or one asking it to stop them. What the events do report is the end of a run: `workflow_run.status_ended` still arrives after an interrupt.